**How a file edit is recorded in the `messages` array**

When Claude uses the text editor tool on the Claude API (`text_editor_20250728`, for Claude 4 and later models), an edit occupies two adjacent turns of the conversation. Anthropic's example, in which `claude-opus-5-6` repairs a syntax error in `primes.py`, shows the arrangement.

The first of the two is an `assistant` turn. It contains a `text` block describing the problem and a `tool_use` block requesting a `str_replace`, the command that swaps one string in a file for another. That response has `stop_reason` set to `"tool_use"`, and the application must now carry out the edit.

The second is a `user` turn written by the application:

```json
{
  "role": "user",
  "content": [
    {
      "type": "tool_result",
      "tool_use_id": "toolu_01PqRsTuVwXyZAbCdEfGh",
      "content": "Successfully replaced text at exactly one location."
    }
  ]
}
```

Its `tool_use_id` repeats the `id` of the `tool_use` block that it answers.

In the Python SDK, the `client.messages.create` call that delivers this result lists the earlier messages first, then the `assistant` turn with both of its blocks, and the `tool_result` turn last. The call includes the same `tools` definition as before.

The reply to that call holds only text, and its `stop_reason` is `"end_turn"`. In it, `claude-opus-5-6` places the bug in `get_primes` at line 19, quotes the loop line before and after the change, and explains that Python needs a colon at the end of statements that open a code block.